Type-checking of responses in the Anthropic Java SDK can cover every call or just one. For every method call by default, enable it while building the client with `AnthropicOkHttpClient.builder()`. For one Messages request, pass a `com.anthropic.core.RequestOptions` object as the second argument to `create`. Both scopes use the same builder method, `responseValidation(true)`.

```java
// All method calls
AnthropicClient client = AnthropicOkHttpClient.builder()
    .fromEnv()
    .responseValidation(true)
    .build();
```

```java
// One request
Message message = client.messages().create(
    params, RequestOptions.builder().responseValidation(true).build());
```